This Claude Code terminal message asks you to approve an action yourself:

```text
Auto mode can't check actions in this session, so this one needs your approval
```

It appears when two conditions hold together: server-side checks aren't reaching the session, and the API has stopped accepting Claude Code's fallback classifier requests. Most actions that auto mode would check then need your approval or are denied. On v2.1.337 or later, the VS Code panel and the Desktop Code tab also ask.